A `spawn-runner` hook in a Claude Code self-hosted environment (Team and Enterprise public beta) can read a session's `--metadata` label, such as a size, from a variable of the form `CLAUDE_RUNNER_META_<LABEL>`. The orchestrator supplies it for labels declared with `--hook-label`, one flag per label, giving a list (`size=small,large`) or a range (`cpus=1..64`). Values outside the declaration stop the session from spawning, but a fixed-fleet runner disregards labels and may still pick the session up. Every replica needs the same declarations, `--min-idle` has to be `0`, and the minimum version is v2.1.328.

```bash
claude self-hosted-runner orchestrator --hooks-dir ./hooks --hook-label size=small,large
```